**How big can a request to the Claude API be? I just got a 413.**

A 413 `request_too_large` error means that your request exceeded the size limit of the endpoint you called. On the first-party Claude API, the maximums are:

| Endpoint | Maximum request size |
| --- | --- |
| Messages, Token Counting | 128 MB |
| Message Batches API | 256 MB |
| Files API | 500 MB |
| Sessions, Agents, Environments (beta) | 32 MB |

No single cap covers the whole API. A 100 MB body fits within the Messages limit but is too large for Sessions. These figures apply to direct calls to Anthropic; cloud platforms such as Amazon Bedrock have different limits, so check your platform's values if you call Claude there.